Tomasz, an engineer at a manufacturing plant, is reviewing a junior colleague's script that posts a nightly maintenance notice to Zoom Team Chat. The access token sits readable in a file, and in a test the notice appeared twice when the job was rerun.

Both problems are named in the Zoom plugin, a partner-built Claude plugin in Anthropic's knowledge-work-plugins repository. Its team-chat skill warns of two pitfalls when building scheduled Zoom Team Chat alerts. The first is "Don’t store tokens in plaintext." The second is "Ensure your cron job is idempotent (avoid duplicate messages)."

A cron job is a task run on a schedule, and an idempotent one has the same effect when repeated as when run once. Tomasz therefore asks for two changes: the token must no longer be kept in plaintext, and a repeated run of the nightly job must not post the same notice again.